**Minutes: kickoff meeting for letting our customers apply for ZDR**

*Background.* Anthropic informed us that our customers ("end customers") apply to it directly for zero data retention (ZDR) on Covered Models. We send enrollment links, and we move a customer's traffic after Anthropic approves that customer.

**Item 1: route.** We checked whether another route applies. Vendors that check and mark end customers themselves follow "Check which end customers are eligible" instead. Vendors whose end users can't direct or prompt the model, and vendors that use a cloud platform, each have guidance to read first. None of the three describes us, so we stay on the standard application path.

**Item 2: prerequisites.** Four are required.

- Legacy ZDR arrangement on the organization serving end customers: in place. Without one, we would have asked the account team.
- Anthropic's approval of our company for Enterprise Frontier Safeguards: received.
- An organization that creates user profiles and links: open, see item 3.
- An admin who can accept the terms in the Verification Portal: open.

**Item 3: organization.** The candidate must be on the Claude API, set to **Customer use** in the portal, and without HIPAA readiness. The organization that serves end customers is the usual choice, and ours meets the first and third conditions. Its portal setting needs checking. If it can't qualify, we contact the account team.

**Item 4: expectations.** Sales asked about turnaround. Anthropic reviews every application, and a review can take several weeks.

**Actions.**
1. Platform lead confirms the **Customer use** setting.
2. Operations finds out who can accept the terms and how to open the Verification Portal.